**`client.beta.messages.create` for requests with skills**

`client.beta.messages.create` is the Anthropic Python SDK call that the Claude Cookbook notebook "Building custom Skills for Claude" (October 15, 2025) uses to send a prompt together with skills. Besides the `container` naming the skills, the call includes the code execution tool and three beta flags. The discounted cash flow (DCF) example sets `max_tokens=4096`, and the notebook's default model is `claude-sonnet-5-5`.

```python
# modeling_skill_id: uploaded skill's ID; dcf_test_prompt: the prompt text
response = client.beta.messages.create(
    model="claude-sonnet-5-5",
    max_tokens=4096,
    container={
        "skills": [
            {"type": "custom", "skill_id": modeling_skill_id, "version": "latest"},
            {"type": "anthropic", "skill_id": "xlsx", "version": "latest"},
        ]
    },
    tools=[{"type": "code_execution_20250825", "name": "code_execution"}],
    messages=[{"role": "user", "content": dcf_test_prompt}],
    betas=[
        "code-execution-2025-08-25",
        "files-api-2025-04-14",
        "skills-2025-10-02",
    ],
)
```